**Q: Do I really need two commands to install a Claude Code plugin from a marketplace I haven't added yet? One to add the marketplace, one to install?**

One is enough since Claude Code 2.1.292, released October 6, 2026. That version added the `--marketplace <source>` option to `claude plugin install`. A marketplace is the source that plugins are installed from. When you pass the option, Claude Code adds that marketplace if it's needed and then installs the plugin from it. The shortcut doesn't get around any restrictions: adding the marketplace this way goes through the same policy checks as `claude plugin marketplace add`. On versions before 2.1.292 the option isn't there, so confirm yours with `claude --version`.